Speaking Claude's replies aloud takes an ElevenLabs voice ID, and the Claude Cookbook's ElevenLabs voice assistant notebook looks one up at runtime in Python. It takes whichever voice comes first in the results (Rachel, in the sample run) and stores that voice's `voice_id` as `VOICE_ID`. Voices, each with `name` and `voice_id`, come from `voices.search().voices` on the ElevenLabs client. Models, each with `name` and `model_id`, come from `models.list()`.

```python
voices = elevenlabs_client.voices.search().voices
VOICE_ID = voices[0].voice_id

for model in elevenlabs_client.models.list():
    print(f"{model.name}: {model.model_id}")
```